The public leaderboard for DeepResearch Bench II, a benchmark that grades research agents against expert-derived rubrics, should be kept apart from the scores Anthropic measured for Claude Sonnet 5.5, Claude Opus 5.5, Claude Fable 5.1, and Claude Fable 5.2. Anthropic states that the two sets of numbers are not comparable. Its runs followed the benchmark's rubric protocol but used Claude Opus 4.6 as the judge, the model that grades each answer. The original benchmark uses a different judge, and an Anthropic judge may favor the house style.